Amazon's gateway is the path for every Admin API request on Claude Platform on AWS, and the user's AWS credentials sign those requests. This covers the organization-management endpoints available on that platform, such as workspaces and usage and cost analytics. Neither of the usual Admin API credentials is accepted there: an Admin API key (`sk-ant-admin...`) doesn't work, and an OAuth token such as `org:admin` doesn't either.